**Price counter or new drawing revision**

Two kinds of customer reply take different routes in Anthropic's Claude for Manufacturing plugin. A new revision of the drawing does not count as a counter-offer and returns to step 7 of `rfq-to-quote`. A counter on price stays with the quote and leaves the CAD design closed: the lines it affects are worked out again from the saved operation record, and the total is not simply adjusted. If the price falls with the scope unchanged, Claude must state that the margin is what moved. These rules come from Step 9 of the `quote-build` skill.